**Q: Does the math-olympiad plugin run the same heavy pipeline for everything, even a quick AIME answer?**

No. The math-olympiad skill in Anthropic's anthropics/claude-plugins-official repository picks its approach by problem type:

- An AIME numeric answer uses best-of-N, meaning several attempts, followed by a majority vote. Verification is an answer check only.
- An olympiad proof (IMO, Putnam or USAMO) gets the full workflow with 5-pass adversarial verification.
- "Is this proof correct?" skips to verification, which is step 4 of the workflow, with adversarial plus spec-gaming checks.
- "Simplify this proof" skips to presentation, which is step 8.

An AIME problem thus gets the lighter treatment, while a request to check or simplify an existing proof enters the workflow partway through.